An engineer on a restaurant booking assistant creates a machine identity in Terraform and expects it to start deploying right away. She finds that creating it granted nothing by itself.

On the Claude API, a service account is only an identity. What it can do comes from its workspace memberships and from the federation rules that target it, which let workloads exchange their identity tokens to act as the account.

A token gets only what two settings both allow: the rule's `oauth_scope` and the account's `organization_role`. In the Anthropic Terraform provider, `organization_role` is an optional argument of `anthropic_service_account` that sets the account's role in the organization, and it defaults to `developer`.

For workspace deployments, she adds an `anthropic_workspace_service_account` with `workspace_role = "workspace_developer"`. She also adds an `anthropic_federation_rule` with `oauth_scope = "workspace:developer"` that targets the account.